`PromptMessage` is the data type for a message inside a prompt template in the Model Context Protocol (MCP), version 2026-07-28. It has a `role`, set to either "user" or "assistant" to indicate the speaker, and a `content` value. The content takes one of five types: text (`text`), image (`image`), audio (`audio`), resource link (`resource_link`) or embedded resource (`resource`). The message below has the user as its speaker and text as its content:

```json
{
  "role": "user",
  "content": {
    "type": "text",
    "text": "Please review this Python code:\ndef hello():\n    print('world')"
  }
}
```